An attorney who handles vendor agreements for a retailer agrees with a suggested change to her team's playbook, though she wants to adjust its wording. Before anything is saved, she wants to see precisely which lines of the team's rules will be different.

Anthropic's Commercial Counsel plugin (`commercial-legal` in the anthropics/claude-for-legal repository) builds that check into its `review-proposals` skill. When she chooses Accept or Edit on a proposal from the playbook-monitor agent, the skill tells Claude to show the exact diff to the practice profile before writing. The profile is this file:

```
~/.claude/plugins/config/claude-for-legal/commercial-legal/CLAUDE.md
```

Picking Accept or Edit is not enough to change it. The skill instructs Claude to apply the change only after the attorney explicitly confirms, so she reads the diff first and then confirms.